Both `inference.region` and `inference.list_models` can stay unset on a self-hosted Claude Managed Agents server that uses the `bedrock` provider. The region setting picks the AWS Region, and in its absence the server takes the Region that the AWS SDK's default chain finds. The list setting (`CMA_INFERENCE__LIST_MODELS`, `bedrock` only) starts at `true`, so the server reads Amazon Bedrock's lists of Claude models. Those lists let agents use a model that came out after the server's release.